Sharing a cloud does not mean sharing tracing coverage for Claude. One Google Cloud offering looks like the Claude API, with OpenTelemetry available on all models for both the Messages API and Managed Agents, and that one is Claude Models on Google Cloud (Anthropic managed). The other looks like Microsoft Foundry and Amazon Bedrock, with an entry for the Messages API on all models and none for Managed Agents. That second offering is Claude Models on Google Cloud (Google managed).